# How to force sandbox mode in Claude Code with an endpoint-managed file

These steps are for IT teams rolling out Claude Code under Claude Enterprise with device management in place. Endpoint-managed settings are policies that IT deploys directly to devices. Managed settings sit at the top of Claude Code's settings hierarchy, so user and project settings cannot override them.

**1. Put two sandbox values in `managed-settings.json`.**

| Setting | Value | Effect |
|---|---|---|
| `sandbox.enabled` | `true` | Forces sandbox mode |
| `sandbox.allowUnsandboxedCommands` | `false` | Blocks unsandboxed execution |

The values point in opposite directions: the sandbox is switched on with `true`, and commands outside it are refused with `false`.

**2. Push the file to every developer machine.** Use your MDM or configuration tool, such as Intune, Jamf, SCCM or Puppet, and target the path for each operating system:

- macOS: `/Library/Application Support/ClaudeCode/managed-settings.json`
- Linux: `/etc/claude-code/managed-settings.json`
- Windows: `C:\Program Files\ClaudeCode\managed-settings.json`

**3. Lock the file.** Apply OS-level permissions so that end users cannot modify it. On enrolled devices, this delivery gives stronger guarantees than server-managed delivery, because the operating system prevents user tampering.

**4. Confirm which source is active.** Run `/status` in Claude Code on a developer machine. Server-managed settings, which an Owner or Primary Owner defines in the admin console, share the same priority tier but do not merge with your file. They are checked first, and if they deliver any keys at all, the endpoint-managed file is ignored entirely, sandbox values included.